A remote MCP server that expects its API key or bearer token under an unusual header name can't simply use that name with Claude. Anthropic has to approve it, and the request goes to `mcp-review@anthropic.com` beforehand. No such step is needed when the server takes the static credential from a standard authentication request header, because names such as `x-auth-token`, `x-api-key`, and `authorization` work for every connector.